Why might reading or writing stored data at Anthropic be slightly slower once your own key is involved? The key never leaves your key management service (KMS), so a data key has to go there and come back each time it is wrapped (encrypted) or unwrapped. That round trip is the source of the small latency that customer-managed encryption keys (CMEK) can add.